**What happens when a device has two kinds of managed Claude Code settings**

A machine can have policy deployed on the device while its user's organization also delivers settings from the claude.ai console. In the default behavior, Claude Code doesn't apply both in full. It picks a single managed source according to rank and takes keys from that one, with some per-key exceptions. Composing every managed source is the option for applying them all. In the ranking, endpoint-managed settings (the device-deployed kind) fall below server-managed settings.